Helping enterprise clients get past AI experimentation and reach real competitive advantage was the stated next use for what Quantium learned while transforming its own work with Claude. The consultancy was bringing those practical insights to clients around the world. That account was given in Anthropic's customer case study by Quantium's Co-founder and CEO, Adam Driussi.